A breakpoint, in Claude API prompt caching, is a `cache_control` marker that ends a cacheable prefix. One request holds a maximum of 4. Any content block is a valid location:

- a tool definition
- a system text block
- a message content block whose type is `text`, `image`, `tool_use`, `tool_result` or `document`

For example, a request might mark its last system text block and a `document` block in a message, using two of the four.